SDK toolsets for browser use and computer use are classes in the Anthropic Python and TypeScript SDKs. They connect the browser use tool, which lets Claude work with webpages, or the computer use tool, which lets Claude control a desktop, to an actual browser or desktop. The classes provide the connection only: the browser or desktop is something that you supply.